Staff at a newly acquired company say that they expected to sign in with their Microsoft accounts. Mei, the identity administrator, wants to see whether their email domain was ever added to the parent organization's list, or whether it was dropped.

The Compliance API records changes to that list. In a `parent_organization_settings_updated` activity from `GET /v1/compliance/activities`, the `updates` array holds the setting changes. An update of type `microsoft_login_domains` means that the list of the parent organization's verified email domains for which Microsoft sign-in is enabled was changed.

```json
{
  "type": "microsoft_login_domains",
  "previous_value": ["example.com"],
  "current_value": ["example.com", "example.org"]
}
```

`previous_value` holds the domains immediately before the change and `current_value` holds the domains immediately after it. Both are optional arrays of strings. Mei compares the two arrays to see which domains were added or removed.